# Where the `.await` belongs in Claude API calls from Rust

Because the Anthropic Rust SDK (currently in beta) is async, the position of `.await` is part of each call's shape. Four cases cover most of what a developer meets.

**Options come before the await.** A per-request setting is chained onto the call first. A request gives up after 10 minutes unless told otherwise, and this one is limited to 20 seconds:

```rust
let message = client
    .messages()
    .create(params)
    .timeout(Duration::from_secs(20))
    .await?;
```

The same `timeout()` method on `ClientBuilder`, as in `.timeout(Duration::from_mins(1))`, sets the default for every request and is followed by `.build()?`.

`with_response()` is placed the same way. It changes the result into a value that carries the HTTP status and headers along with the body:

```rust
let response = client.messages().create(params).with_response().await?;
println!("{} {:?}", response.status(), response.headers());
println!("{}", response.into_body().text());
```

**A pager is awaited inside the loop.** List methods hand back a single page. `auto_pager()` walks through all items and requests more pages when it needs them, and each `try_next()` is awaited:

```rust
let mut models = client.models().list(ModelListParams::new()).auto_pager();
while let Some(model) = models.try_next().await? {
    println!("{}", model.id);
}
```

**A file on disk is awaited mid-chain.** An `Upload` is the value that describes a file to send. With `Upload::from_path()`, the await comes before the content type:

```rust
let upload = Upload::from_path("report.pdf")
    .await?
    .content_type("application/pdf");
```

**Content in memory needs no await.** `Upload::from_bytes()` takes the content and a file name, and the content type follows at once:

```rust
let upload = Upload::from_bytes("Crabs walk sideways.", "notes.txt").content_type("text/plain");
```